**An API key is the only way to authenticate with the Claude API, right?**

API keys are one option among several. Claude Platform authentication methods include CLI sign-in, Workload Identity Federation, App Attest and API keys, and the Authentication guide compares them. For local development, signing in with the `ant` CLI is recommended:

```bash
ant auth login
```

Afterward, the SDK and the CLI use those credentials automatically unless `ANTHROPIC_API_KEY` is set. Code that runs in CI or on a server with an identity provider should use Workload Identity Federation instead. If you choose an API key, export it as `ANTHROPIC_API_KEY`, which the SDK and the CLI read automatically. App Attest is another listed method, covered in the same comparison.